Before approving a Windows video project, an engineering manager named Olu asks her team why the library they chose is laid out the way it is and what that layout gives them. The SDK Architecture Pattern guide in the partner-built Zoom plugin, from Anthropic's knowledge-work-plugins repository, gives four reasons that the Zoom Video SDK pattern works.

Singletons come first: each feature has one instance, so there is no object lifecycle management. Second is the observer design, in which events arrive as callbacks on a delegate class, producing decoupled, event-driven code. Third, objects are arranged as a tree that the app navigates, for example from `sdk->getSessionInfo()` to `session->getMyself()`, and this gives predictable access patterns. The fourth reason is consistency. Because the same pattern appears everywhere, the guide states the benefit as "Learn once, apply everywhere."